**Recipe: a product-manual assistant that is cached before its first question (Python, `claude-opus-5-6`)**

This recipe joins two prompt caching patterns of the Claude Messages API. The system message holds short instructions followed by a long manual, and a pre-warm request (`max_tokens=0`, which generates nothing) writes it to the cache at startup.

```python
client = anthropic.Anthropic()

SYSTEM_PROMPT = [
    {"type": "text", "text": "You answer questions about the espresso machine manual."},
    {
        "type": "text",
        "text": "[Insert the full manual here]",
        "cache_control": {"type": "ephemeral"},
    },
]

def prewarm_cache() -> None:
    client.messages.create(
        model="claude-opus-5-6",
        max_tokens=0,
        system=SYSTEM_PROMPT,
        messages=[{"role": "user", "content": "warmup"}],
    )

def respond(user_message: str) -> anthropic.types.Message:
    return client.messages.create(
        model="claude-opus-5-6",
        max_tokens=1024,
        system=SYSTEM_PROMPT,
        messages=[{"role": "user", "content": user_message}],
    )

prewarm_cache()
response = respond("How often should I descale it?")
for block in response.content:
    if block.type == "text":
        print(block.text)
```

The breakpoint sits on the manual, the last system block. The instruction block above it has no marker yet is cached too, because the prefix covers the entire system message. The user message, whether it is `"warmup"` or a real question, falls after the breakpoint and is not cached.

The two functions differ only in `max_tokens` and the user text. Sharing `SYSTEM_PROMPT` keeps the cached part the same in both.

The `usage` block follows a fixed pattern. On the first request, here the pre-warm, `cache_creation_input_tokens` holds the system message's tokens and `cache_read_input_tokens` is 0. On requests inside the cache lifetime, 5 minutes by default, those tokens appear under `cache_read_input_tokens` and creation drops to 0. Throughout, `input_tokens` counts only the user message.